**Review notes on a CI script that upgrades an MCP tunnel**

The script below is meant to move an MCP tunnel (Claude Platform, research preview, programmatic access) off Anthropic's Helm chart 1.x and rotate its tunnel token in the same run.

```bash
helm upgrade mcp-tunnel \
  oci://us-docker.pkg.dev/anthropic-public-registry/charts/mcp-tunnel \
  -n mcp-tunnel --reuse-values
```

**No version pin.** Every `helm upgrade` of this chart should carry `--version`. Otherwise a pipeline run can pull a newer chart that nobody planned for.

**`--reuse-values`.** Replace it with a complete `values.yaml`. Because of Helm's deep merge, routes that were deleted can silently survive the upgrade.

**Stale tunnel ID key.** The repository's values still use `api.wif.tunnelId`. Chart 2.0.0 moved the ID to `tunnel.id`, so before upgrading, move the `tnl_...` value and remove the old key. An unset `tunnel.id` would be safe, since the setup component (the Job that provisions credentials through Workload Identity Federation) reuses the ID in the `mcp-tunnel` Secret, but the file should stay accurate. Outside the script, someone must switch the federation rule from `org:manage_tunnels` to `workspace:manage_tunnels` in the Claude Console.

**Rotation never happens.** It takes two things: an incremented `tunnel.tokenVersion` in `values.yaml`, and `--set setup.force=true`, because upgrades re-run the setup component only when forced. A revocation step is unnecessary; federation leaves no API token to revoke.

Suggested replacement:

```bash
helm upgrade mcp-tunnel \
  oci://us-docker.pkg.dev/anthropic-public-registry/charts/mcp-tunnel \
  --version 2.1.0 \
  -n mcp-tunnel \
  -f values.yaml \
  --set setup.force=true
```

For later routine changes to routes, replica count or NetworkPolicy, run the same command without the `--set setup.force=true` flag.